A songwriting companion app sorts its users into "fine" and "blocked" with one check, and anything it doesn't recognize falls into "fine". The developer wants the sorting to match Anthropic's enforcement on each account.

User profiles on the Claude API carry an `enforcement_status` field that summarizes open enforcement actions. It is `banned` while a ban is open, `restricted` while any other action is open, and `unrestricted` when none is. Any other value should be treated as `restricted`, so the app's fallback points the wrong way. This TypeScript helper fixes it:

```typescript
function normalizeStatus(status: string): string {
  if (status === "banned") return "banned";
  if (status === "unrestricted") return "unrestricted";
  return "restricted";
}
```

Responses omit the field when the request's `anthropic-beta` header has `user-profiles-2026-09-04` or an earlier user profiles beta, so remove that beta first.